**We're building an app on the Agent SDK, and one MCP server we use marks a tool as needing user interaction. I assumed that makes it unusable outside the terminal. True?**

No. An MCP server marks such a tool by setting `_meta["anthropic/requiresUserInteraction"]` to `true` in its `tools/list` entry, and calls to it do arrive at the Agent SDK's `canUseTool` callback, which is able to approve them. That's allowed because your SDK application is expected to put those calls in front of a user, so build your callback to do that.

The restriction you may be thinking of applies to Claude Code's non-interactive mode with `--permission-prompt-tool`, where an `allow` result for a flagged tool is converted to a deny.